A newsroom tool lets Claude operate layout software and also offers a custom `save_draft` tool whose calls use fine-grained streaming. After the team adopted `computer_toolset_20260801`, requests failed with a 400 error until someone deleted a header. Requests now succeed, but fine-grained streaming has stopped, and nothing reports a problem.

The deleted header was `fine-grained-tool-streaming-2025-05-14`. The Claude API returns a 400 error when that beta header is sent alongside the computer use toolset, so removing it was right, but it was only half of the fix. The replacement is a field, `eager_input_streaming: true`, set on each user-defined tool that needs fine-grained streaming, in this case `save_draft`. When the field is missing, fine-grained streaming is simply off and no error is raised, which is why the team saw no warning.